Ravi administers a Linux server and relies on reboots to wipe scratch files. After a restart he notices pasted screenshots and output from background jobs still sitting under a hidden `.ccd` folder in a developer's home directory.

Those files come from Claude Desktop's SSH remote sessions. On a Linux or macOS host where Claude Code can't use its own folder in the host's temporary directory, it writes its temporary files to `~/.ccd/t/` instead. Pasted images and background task output are examples of what lands there. A restart of the host doesn't clear this folder, so Ravi's reboot routine won't empty it. He should include `~/.ccd/t/` when he looks at what takes up space in users' home directories.